Rerunning infrastructure code makes the owner of a ski-rental booking app nervous: one mistyped value might leave her storage half-changed. Her Amazon S3 bucket is a customer-held bucket for Enterprise Frontier Safeguards (EFS) on Claude Platform, created with the Terraform file `customer-bucket-setup.tf`.

Two preconditions (checks that Terraform runs before changing a resource) cover the likely slips. The one on the bucket fails when the AWS provider's region differs from the `region` variable. The one on the bucket policy fails when `organization_id` or `user_profile_id` differs from the values that the directory kept from an earlier apply, since new ids would rename the roles and cut off Anthropic's access. Either failure halts the apply with nothing changed, and the error message explains the fix.

She should run only the file that comes from the Claude Console. The copy in Anthropic's documentation is for review only and must not be deployed.